**I've looked after stockrooms for years and I'm now trying the Barcode Generator plugin for Claude. What kinds of jobs is the piece called `barcode-generator` supposed to handle?**

Its description on the Claude marketplace says to use it "when someone needs a barcode, a QR code or a sheet of barcode labels to print". The examples given there include price labels for a shop or a market stall, inventory or asset stickers, and numbered labels. For stockroom work, the inventory or asset stickers and the numbered labels are the closest matches. The `barcode-generator` component is one of two that come with the Barcode Generator plugin, alongside Pagespool for Zint.